**Questions about Claude Code login errors with Ping Identity SSO**

**Why does the Claude Code CLI report an email mismatch when I sign in?**
One cause is a Ping Identity setup (PingOne or PingFederate) in which SCIM provisioning, which creates your seat, and single sign-on (SSO), which logs you in, send Claude different emails. The CLI error during authentication is one of four symptoms. The others are an "Account creation is blocked" message, a "Check which account you're signed in to" mismatch in which the SSO callback shows a different email than you entered, and landing on a free personal account when organization creation is not restricted.

**Can this happen on my plan?**
It can on Enterprise plans and in Console organizations that use SCIM provisioning. A Team plan cannot have this mismatch, because Team plans don't have SCIM provisioning.

**My administrator corrected the mapping and ran a full sync. What do I do in Claude Code?**
Log in again:

```
claude auth login --sso
```

For a Console organization, run this instead:

```
claude auth login --console --sso
```

Then confirm that the email matches your provisioned seat.

**The mappings look the same, and access still fails. Who can help?**
Claude's Support team takes this case. Support can also confirm the email that Claude recorded for a specific person during SCIM provisioning, help clean up ghost accounts (wrong-email seats) and rogue free orgs, and look into an out-of-seats error that appears despite available contracted seats. The request should carry three things: the organization's domain, the affected person's email and screenshots of the attribute mappings.